**When Claude Code ignores a sign-in of the wrong kind**

Claude Code may show its first-launch login prompt to someone already signed in because a settings file demands a different type of account. A claude.ai account is disregarded when the required method is `"console"`, and an API key left from a previous Claude Console login is disregarded when it is `"claudeai"`. Logging in with the matching kind of account solves it. Both values belong to the setting `forceLoginMethod`.